**Q: The same customer shows up twice in a QuickBooks top-customer ranking I was preparing for our board. What's going on?**

That matches Trap 3 in the QuickBooks report traps file of Anthropic's Small Business plugin. The sales-by-customer summary returns two rows for any customer that has sub-customers underneath it: a summary row for the parent, and a separate total row carrying the same figure. The report's own top-customer list contains both.

Read naively, the customer appears twice in the ranking, and every concentration figure derived from it is overstated. The file says this matters most where concentration is reported to a board. Its rule is to drop the total rows and keep the parent summary row.